`OfBashTool20250124` is the variant of `anthropic.ToolUnionParam` that holds the bash tool in the Anthropic Go SDK. It takes a pointer to `anthropic.ToolBash20250124Param`, with `Type` set to `"bash_20250124"` and `Name` set to `"bash"`. The union value goes in the `Tools` slice of `MessageNewParams`. Like every request union, each `ToolUnionParam` can have only one non-zero `Of` field.

```go
Tools: []anthropic.ToolUnionParam{{
	OfBashTool20250124: &anthropic.ToolBash20250124Param{
		Type: "bash_20250124",
		Name: "bash",
	},
}},
```